**Building your own checks like the security-guidance plugin**

*Question:* I like how the security-guidance plugin jumps in after edits and commits in Claude Code. I assume it relies on some private internal mechanism. Could I build a check of my own that fires at those moments?

*Answer:* You can. The plugin is built entirely on hooks, the Claude Code mechanism for running your own code at specific points in Claude's loop, and your checks can attach at the same lifecycle points. The plugin registers these:

- `SessionStart`: bootstraps its Python environment
- `UserPromptSubmit`: captures the working-tree baseline
- `PostToolUse` on `Edit`, `Write`, and `NotebookEdit`: per-edit pattern match
- `Stop`: end-of-turn diff review
- `PostToolUse` on `Bash`, filtered to `git commit` and `git push`: commit and push review

Its code at https://github.com/anthropics/claude-plugins-official/tree/main/plugins/security-guidance shows a hook making a separate model call and returning the result to the session.